On a smart-thermostat cloud service, large refactors get fanned out file by file. The engineer wants that fan-out to be review only, while for everyday work the lead agent should still be able to call a test writer or start a copy of itself.

Claude Managed Agents (beta) keeps two separate rosters in a `multiagent_20261001` config. The `subagents` block lists whom the lead can delegate to directly, each in its own thread. The `workflows` block lists who is available in workflow runs, the mechanism for work with many pieces. The second list can be shorter than the first. In the Python SDK, where `reviewer` and `test_writer` are agents created earlier, give workflow runs only the reviewer:

```python
multiagent={"type": "multiagent_20261001",
            "subagents": {"type": "enabled",
                          "predefined_agents": [reviewer.id, test_writer.id, {"type": "self"}],
                          "inline_agents": {"type": "disabled"}},
            "workflows": {"type": "enabled", "predefined_agents": [reviewer.id],
                          "inline_agents": {"type": "disabled"}}},
```